A Messages API request that connects Claude to remote Model Context Protocol (MCP) servers must carry a beta header, the mechanism that gives access to features before they join the standard API. Which values work for this MCP connector depends on the platform. Developers on the Claude API or on Claude Models on Google Cloud (Anthropic managed) choose one of three: `mcp-client-2025-11-20`, `mcp-client-2026-09-15` or `mcp-client-2026-11-21`.